**How leadership of MCP releases passes from one cycle to the next**

Whoever leads the next Model Context Protocol (MCP) release is already known during the current one, because the job passes to the person now serving in the supporting post. That person is the secondary release manager, who becomes the primary release manager one release later. Before planning for that later release starts, Core Maintainers choose someone new for the secondary role. The first release is exempt from this sequence, so its primary release managers can hold the role without having been secondaries.